A museum runs online guided talks for visitors from many countries, and its web developer, Rafael, added a language dropdown beside the embedded meeting. He wanted the meeting's own buttons and labels to change when a visitor picked a new language, while the page was running.

The Zoom Meeting SDK Web skill in the partner-built Zoom plugin, found in Anthropic's knowledge-work-plugins repository, gives a pattern for switching language at runtime. It uses `ZoomMtg`, the object behind the full-page Client View. On the selector's `change` event it makes three calls in a fixed order: `ZoomMtg.i18n.load(lang)`, then `ZoomMtg.i18n.reload(lang)`, then `ZoomMtg.reRender({ lang })`.

```javascript
document.getElementById('language').addEventListener('change', (e) => {
  const lang = e.target.value;
  ZoomMtg.i18n.load(lang);
  ZoomMtg.i18n.reload(lang);
  ZoomMtg.reRender({ lang });
});
```

The first two calls take the language value directly, while `reRender` takes it wrapped in an object.